**Should I email Anthropic right away? A tenant we reconcile daily through the Compliance API went from 200s to a string of 404s on the Security posture endpoint.**

Check internally first. Find someone who has access to the Security posture page and ask whether the page was turned off for that organization. That explains the 404s without outside help.

If they confirm that the page was not turned off, contact your Anthropic representative.

This order applies to an organization that returned a 200 earlier and has since returned a 404 on several runs in a row. It needs a person once, so don't repeat the inquiry each day. An organization that the endpoint does not serve returns a 404 on every run, which is a different case.